A spreadsheet analysis tool has Claude run code on sales figures, and its maintainer is writing an onboarding guide. She has found the request parameter for where the model runs and assumes it also covers where that code executes.

It does not. On Claude Platform, code execution counts as endpoint processing, as does image transcoding, and its location follows the workspace geo. Workspace geo also controls where data is stored at rest. It is a workspace-level setting in the Claude Console, separate from inference geo, which covers model inference only and is set with `inference_geo` or a workspace default.

For her guide: workspace geo is chosen in the **Workspace geo** field when a workspace is created in the Console, it can't be changed afterward, and `"us"` is currently the only available value. On Claude Platform on AWS, workspace geo is not configurable.